**Which stream event tells me that a Claude Messages API response was refused?**

Parsing the events by hand. Where do I look, and can I get a reason?

**Answer:** Look at the `message_delta` event. When a safety classifier stops a Claude Messages API response while it streams, that event carries `stop_reason` with the value `"refusal"`. The same event holds `stop_details`, an object with two descriptive fields, `category` and `explanation`. After `message_delta`, a `message_stop` event ends the stream. So the order at the end of a refused stream is `message_delta` with the stop reason and details, then `message_stop`. Either descriptive field can be `null`, so your parser should allow for that.